**Q: My understanding is that the model list written into the Claude Cookbooks `model-check` command yields to the live docs when they disagree. Is that right, and which models does it name?**

That's correct. The `model-check` command in anthropics/claude-cookbooks names four current public models:

- `claude-opus-5-5`
- `claude-sonnet-5-5`
- `claude-fable-5-1`
- `claude-haiku-4-5`

It introduces them with "currently" and then adds "trust the fetched page if it differs". The fetched page is the models overview at https://platform.claude.com/docs/en/about-claude/models/overview.md, which Claude retrieves before checking anything. When the overview shows a different set of models from the four written into `.claude/commands/model-check.md`, Claude goes by the overview in deciding whether a pull request's model references are current.